A novelist's writing companion forgets the cast between chats. To compensate, the developer pastes a growing document of character names and plot points into each new conversation and updates it by hand.

The memory tool on Claude Platform is built for this. It lets Claude store information and retrieve it across conversations, using files that you control. A character's backstory saved on Monday can be read back in Thursday's chat.

Memory is an Anthropic-schema client tool, which splits the work in two. Anthropic publishes the tool's schema and trains Claude on it. The writing app still runs each call: when Claude returns a `tool_use` block, the app performs the requested operation on its own files and replies with a `tool_result`. It is not a server tool, so the developer does need handler code.